**Mixing Fable and Mythos across the two roles**

*Newbie here. Can a Fable model run my request while a Mythos model advises, or must the families match? Looking at 5.1 and 5.2 on the Claude API advisor tool (beta).*

The families can be mixed; the version is what restricts you. The executor is the request `model` and the advisor is the `model` in the tool definition.

- `claude-fable-5-1` and `claude-mythos-5-1` executors accept `claude-fable-5-1`, `claude-mythos-5-1`, `claude-fable-5-2` or `claude-mythos-5-2`.
- `claude-fable-5-2` and `claude-mythos-5-2` executors accept only `claude-fable-5-2` or `claude-mythos-5-2`. Every other advisor returns a 400, including both 5.1 models.

So `claude-mythos-5-2` can advise `claude-fable-5-1`, while `claude-mythos-5-1` can't advise `claude-fable-5-2`. No Opus, Sonnet or Haiku model is a valid advisor for any of these four executors.